**Troubleshooting: the Safety Case is still `open` after we responded**

*Applies to:* Enterprise Frontier Safeguards (beta), when your team answers a Safety Case, Anthropic's request to investigate a set of messages, by writing a response file to your Case bucket, the storage bucket that holds these files.

*Symptom:* The response file is in `review-responses/`, but the Safety Case file still shows `status.type` as `open`.

*Less than a day since the write:* Wait. Anthropic's check of `review-responses/` is scheduled rather than instant, and the file may not have been read yet.

*A day or more since the write:* Check the file for validity. Anthropic sends no message about an invalid response file, so you have to compare it with the rules yourself and then replace it. Points to inspect include:

- The path is `review-responses/<case_id>.json` on Amazon S3, or `<organization ID>/review-responses/<case_id>.json` on Google Cloud Storage, and the ID matches the `case_id` field and starts with `rvc_`.
- `schema_version`, `case_id`, `submitted_at` and `determination` are present, with no extra fields beyond `policy_categories` and `verdicts`.
- `policy_categories` has one to four values with `violation` and none with `no_violation`, with no repeats.
- Each category is one that a Safety Case can hold, and each `item_id` belongs to the case and appears once.
- The content is plain JSON of at most 256 kB, with no duplicate key and no byte order mark. Windows PowerShell 5.1 adds one.
- The file uses the bucket's default encryption.

*How you know the fix worked:* After reading a valid replacement, Anthropic rewrites the Safety Case file so that `status.type` reads `closed`. Replace the file while the case is open, because a response written after closure is disregarded and the case cannot be reopened.